**Prompting for a schedule that people will follow**

If a project manager wants a schedule for human engineers, the prompt to Claude Sonnet 5.6 should make two things explicit: that a timeline is wanted, and who does the work. An example is "Give me a timeline for this rollout; two engineers on my team will do it." Otherwise, the plan might skip timelines and waiting periods, and any estimate usually treats the model as the worker. Those rough estimates rest on the writing speed that the API reports to the model.